**Q: My understanding is that a competitor comparison through the Brand24 app in Claude just counts how much each brand is discussed. Is volume all it looks at?**

Volume is only one of four measures. The Brand24 listing gives the example prompt "Compare my brand with competitors." and says it analyzes share of voice, sentiment, reach and discussion volume. The analysis runs across multiple brands, and according to the listing you get it without building reports manually. As with other questions asked through the Brand24 app, Claude answers from your Brand24 data.